**From data-sharing rules to personal benchmarks**

Planning collaboration and data sharing comes under "Lay the groundwork", and persistent context under "Give AI the context and goals it needs". Seven habits appear in "Build good habits for working with AI", while handing over workflows belongs to "Learn to work agentically". Experimenting with what AI can do today falls in "Find the edge of Claude's evolving capabilities". Measuring new models is covered by "Set benchmarks for the progress that matters to you". Together these make up the six sections of the Claude Academy course "AI Fluency for Scientists (beta)".